To tell whether an API key acts as a person, as a service account, or as neither, check the identity that the Claude Admin API reports for it. A value of `{"type": "user_actor", "user_id": "user_..."}` marks a personal key. A value of `{"type": "service_account_actor", "service_account_id": "svac_..."}` marks a service account key, which acts as a non-human identity. A `null` marks a workspace key. All three appear in the key's `principal` field.